**C# LSP: a language server plugin for Claude Code**

C# LSP, whose identifier is csharp-lsp, is a plugin in the Claude plugin marketplace on claude.com. Its listing summarizes it as a "C# language server for code intelligence." The plugin integrates a C# language server into Claude Code so that Claude Code has code intelligence when working on C# projects.

A language server is a separate program that analyzes source code in one language and supplies information about it to another tool. The server behind C# LSP is csharp-ls, which is based on Roslyn. The plugin provides the integration with Claude Code, and csharp-ls powers the analysis.

According to the marketplace listing, the plugin enables five capabilities for .cs files:

1. **Intelligent code completion**, which proposes how to finish the code being written.
2. **Real-time diagnostics**, meaning problems reported as the code is worked on.
3. **Symbol navigation**, for moving between named elements of the code.
4. **Hover documentation**, which shows documentation for an element of the code.
5. **Refactoring**, the restructuring of existing code.

The listing also states which kinds of project are covered. C# LSP supports .NET Core, it supports .NET Framework, and it supports multi-project solutions, in which several projects are grouped together. A developer whose code targets .NET Framework therefore uses the same plugin as a developer whose code targets .NET Core.